`not_found_error` responses from the Claude API that open with `model: <id>` leave one question unanswered: does the model exist? The API returns an identical 404 for a model ID that doesn't exist and for a real model that the organization cannot use, and it does not reveal a model's existence to callers without access. To find out what the organization can call, request the model list:

```
GET /v1/models
```